**Decision guide: read-only or read-write for a Claude Enterprise connector**

Connectors give Claude access to other applications. An Owner or Primary Owner holds three controls over them: which connectors are added to the organization, which groups get each one, and, where a connector offers the choice, whether access is read-only or read-write. This guide covers the third control.

| Level | What Claude can do | Examples | Risk |
|---|---|---|---|
| Read | See the connected system | Fetch a doc, search a tracker, read a dashboard | Lower |
| Write | Change or overwrite information while acting as the member | File a ticket, edit a page, create an entry | Higher |

**Choose read-only when the group needs to look things up.** Each of a connector's write and delete tools is set to Always allow, Needs approval, or Blocked. Setting those tools to Blocked is how the connector is held read-only.

**Choose read-write when the group's workflow needs Claude to change the system.** Treat this as a different kind of approval from read access. Consider having the organization's named data-risk owner approve each write grant, so that the person who owns the risk is the one managing it.

**Account for Cowork.** There, a member still confirms each connector write unless the setting Allow "Always allow" for connector tools is on. Check that setting when judging a write grant, since it determines whether each change in Cowork waits for the member's confirmation.

The depth control exists only for connectors that offer it. Adding a connector and scoping it to groups remain Owner or Primary Owner decisions in every case.